`GET /v1/compliance/apps/chats`, the List chats endpoint of the Claude Compliance API, accepts two named request headers. The first is `anthropic-version`, a string that carries the API version, such as `2026-10-21`. The second is `x-api-key`, also a string, which is marked optional. The endpoint lists chat metadata with filters for targeted compliance review, and of these two headers only `x-api-key` may be left off a request.